Progress rows in a patent-search dashboard keep overwriting each other. The developer stores them in a dictionary keyed by helper name, and three rows all arrive under the name `prior-art-scout`.

Nothing is wrong with the data. In a Claude Managed Agents (beta) multiagent session, every agent works in its own session thread, and the primary thread's agent can call multiple copies of a single subagent. Each copy gets a thread, so several threads end up associated with one `agent`. A workflow run creates session threads as well, which is another source of rows.

The fix is to key the rows by thread, not by agent. In Python:

```python
rows = {}
for thread in client.beta.sessions.threads.list(session.id):
    rows[thread.id] = thread.status
```

Three copies of the scout now produce three separate rows.